**Choosing which Mantle model Claude Code runs**

There are two ways to pick a model served by Mantle, Amazon Bedrock's endpoint for Claude in the native Anthropic API shape. From inside Claude Code, use the `/model` command. From the shell, pass a Mantle ID that the organization has been granted to the `--model` flag when launching Claude Code. This example starts Claude Code with the Mantle ID for Claude Haiku 4.5:

```bash
claude --model anthropic.claude-haiku-4-5
```